Four is the number of role-based Claude certifications that can be earned by members of Anthropic's Claude Partner Network. Three of them carry the Foundations label and one carries the Professional label. The Foundations group consists of Claude Certified Associate: Foundations, Claude Certified Developer: Foundations and Claude Certified Architect: Foundations, and the remaining certification is Claude Certified Architect: Professional.